**Question:** Our internal helpdesk gets "what's the VPN address" and "why does this migration deadlock" through the same endpoint. Last I knew, thinking on the Claude API meant a fixed token budget, which would be wrong for one of those. Still true?

**Answer:** Not with adaptive thinking. There you set no token budget at all. Claude looks at each request and determines whether to think, and if so, for how long.

A mixed queue like yours is the case this suits. The deadlock question gets the reasoning it needs, while the VPN lookup stays fast, and both go through the same request setup:

```python
thinking={"type": "adaptive"}
```

That value is passed to `client.messages.create` in the Python SDK. Adaptive thinking takes no `budget_tokens`.